A ski-resort concierge chat primes its long trail-and-lift prompt once when the server starts at dawn. Guests who write right away get fast replies, but after a quiet half hour the next guest waits through a cold start.

The priming call is a Claude API cache pre-warm (`max_tokens: 0`), and the entry it writes is subject to the prompt cache TTL, the time an entry stays usable. To carry the entry across idle gaps, the developer has two options. With the default cache, re-warm at least every 5 minutes, just under the TTL. Otherwise switch to the 1-hour TTL, `ttl: "1h"`, and re-warm less often.

Scheduled re-warms are needed only when gaps in traffic exceed the TTL. During busy afternoons, when guests write more often than every 5 minutes, their own requests keep the cache warm and an interval re-warm should not be added.